**Logging in to Claude Code over SSH**

When Claude Code is running over SSH, or its login launches a browser on a computer other than the one in front of you, sign-in can still be completed from a local browser. The auth URL is opened locally, and the resulting code gets pasted into the terminal where Claude Code is waiting. To get that URL copied in the first place, hit `c` while the login prompt is showing.